`scripts.run_loop` runs the description optimization loop of the skill-creator skill in Anthropic's claude-plugins-official GitHub repository, the process that improves a skill's description for triggering accuracy. Claude saves the eval set, the JSON file of test queries, to the workspace and starts the script in the background:

```bash
python -m scripts.run_loop \
  --eval-set <path-to-trigger-eval.json> \
  --skill-path <path-to-skill> \
  --model <model-id-powering-this-session> \
  --max-iterations 5 \
  --verbose
```

While it runs, the skill tells Claude to tail the output periodically and update the user on the current iteration and the scores.